**Five misconceptions about stopped responses on the Claude Messages API**

Each belief below concerns `stop_reason`, the field of a successful response that explains why Claude stopped generating.

**"To get the longest possible output, I must count my input tokens first."** The calculation is unnecessary. Request a large `max_tokens` and inspect the result. A `stop_reason` of `model_context_window_exceeded` means that the response filled the model's context window, so it got the most tokens possible for that input.

**"The first streaming event tells me why the response ended."** The first event, `message_start`, has `stop_reason` set to `null`. The value arrives in `message_delta`, and no other event supplies it.

**"Tool use always means writing my own loop."** For most use cases, the SDK's tool runner does the job with much less code. It executes the tools and takes care of the `tool_use` loop, result formatting and retries. Async tools are the exception, since the tool runner does not support them.

**"Asking Claude to continue and joining the text is always safe."** It is unsafe when the request enables Resumable Messages, a beta feature in which one turn can span several requests. In that case, a truncated response leaves the incomplete block out of `content`, so text stitched together from "please continue" requests can have gaps. Follow the Resumable Messages steps for resuming a turn.

**"A refusal is a dead end."** A `stop_reason` of `refusal` means that Claude declined to respond. The application can read `stop_details` and retry the request on a fallback model. That retry can take place server-side, or the application can perform it in its own client code.